**What does a silent failure of an EFS customer-owned bucket look like? Everything on our dashboards is green.**

It can look exactly like that. For customer-owned storage in Enterprise Frontier Safeguards (EFS, in beta), neither an email nor the bucket's status is a dependable warning. The Admin API field `status.healthy`, which reports the bucket's latest check, can remain `true` after the bucket has stopped working. The sign to trust is inside the bucket: Sealed Safety Data lands as objects under `slab/`, so a failure shows up as new objects no longer appearing there. Watch that folder. When arrivals stop, report it to your Anthropic account team as soon as you can and start the repair, because the data from a failed write can be lost if the bucket isn't restored within about 46 hours of the request.